# Wording the operator messages for a plugin promotion tool

An internal tool that wraps `POST /v1/organizations/plugins/{plugin_id}`, the Claude Enterprise Plugins API call that changes which version members are served, should tell its operator what to do next. These messages translate the responses.

| Response | Message to display |
| --- | --- |
| `400` for the body | "Send only `served_version_id`, with an ID that starts with `pluginver_`. The values `latest` and `null` are refused." |
| `404` for the version | "This plugin has no such version. Copy an ID from `GET /v1/organizations/plugins/{plugin_id}/versions`." |
| `409 scan_pending` or `400 scan_failed` | "Content scanning is on, and members cannot be served this version." |
| `409` with no `error_code` | "An upload or another served-version change is running on this plugin. Try again shortly." |
| `409 skill_name_taken` | "This plugin is in the library marketplace, and an organization skill now has the name of a skill in this version. Pick another version, upload one with the skill renamed, or remove the organization skill in claude.ai." |
| Any `5xx` | "Outcome unknown. Retrying." |

The status alone is not enough to pick a message: three different situations share `409`, so the tool has to read the error code as well.

The last row must never say "nothing changed", because the served version might have moved despite the error. Repeating the request is safe, so the tool retries with backoff up to a limit that you set. Before giving up, it calls `GET /v1/organizations/plugins/{plugin_id}` and prints `served_version_id`. A `503` is usually temporary, with an unavailable scan result as one cause. When it persists, the closing message should offer two options: choose another version or contact support.